Maintenance role deletes, on Claude Platform, cover objects under `slab/` and `media/` in a customer-owned Amazon S3 bucket for Enterprise Frontier Safeguards (EFS, beta). Anthropic uses the role on a `slab/` object only after everything in that object is past its retention period. Since the bucket keeps versions, the delete merely adds a delete marker. The old version remains until the lifecycle rules permanently delete it, at least 3 days later, and then remove the marker.